Months ago, a wedding-planning app attached a hastily named encryption key to its Claude Platform workspace. Its developer has now made a tidier key and wants to swap it in, but the attempt is refused:

```text
This workspace already has a different external key attached.
```

The message concerns customer-managed encryption keys (CMEK), keys held in the customer's own key management service. It means that the workspace already has one, and a workspace's key can't be replaced. Trying the attach again won't change that.

To use the new key, the developer creates a new workspace and attaches the key there. The new workspace must be one that retains data, since a CMEK key needs that. If the **Encryption key** setting doesn't appear for it, she selects **Standard data retention** for the workspace first.